A network engineer building a VPN service proposes to protect a risky decoder by letting it run only after the handshake finishes. A colleague asks how much protection that really buys.

The Claude Security plugin's Default Attack Surface Reduction stage calls this protocol session state depth, one of its four reachability axes. It runs from reachable at the first message, to only after negotiation, to only in a deep, established session. Each state transition the attacker must legitimately drive shrinks the attack surface reachable outside a predefined state machine model.

The stage treats this axis as the weakest of the four, because state machines can often be driven cheaply. It tells Claude to prefer authentication, interaction or configuration gating when those are available. State depth remains useful for ordering checks inside a pre-auth attack surface, where code is reachable before login.